In a wedding-planning web app, one long-lived Claude client writes invitation wording for all customers. The team adds a staff-only preview screen whose calls should carry a different header value, and they worry that changing it for the preview would alter customer traffic too.

`WithOptions` in the Anthropic C# SDK avoids that problem by returning a copy of the client. It takes a function that receives the options and returns modified ones, written with C#'s `with` expression. Headers placed in `ExtraHeaders` go out on the copy's Claude API requests, while the original client is left unchanged.

```csharp
var previewClient = client.WithOptions(options => options with
{
    ExtraHeaders = new Dictionary<string, string> { ["anthropic-workspace-id"] = "wrkspc_other" },
});

var message = await previewClient.Messages.Create(new MessageCreateParams
{
    Model = "claude-opus-5-6",
    MaxTokens = 1024,
    Messages = [new UserMessageParam { Content = "Draft a beach wedding invitation." }],
});
```

Customer-facing code keeps calling `client` as before.